"Search Then Create a Zoom Doc" is a four-step pattern in the zoom-mcp skill of the partner-built Zoom plugin, part of Anthropic's knowledge-work-plugins repository. Claude calls `search_meetings`, calls `get_meeting_assets` with the meeting ID or UUID, switches to the dedicated zoom-docs-mcp server, and then calls `create_file_with_content` with `file_name` and `content` parameters.

```text
Step 1:
search_meetings
  q: "Q1 planning"

Step 2:
get_meeting_assets
  meetingId: "MEETING_ID_OR_UUID"

Step 3:
switch to the dedicated zoom-docs-mcp server

Step 4:
create_file_with_content
  file_name: "Q1 Planning Summary"
  content: "# Decisions\n\n- ..."
```